**Q: I put my skills, README, and `.mcp.json` inside `.claude-plugin/` to keep my Claude plugin tidy. That's the right layout, isn't it?**

It isn't. The `.claude-plugin/` folder holds one file only: the manifest, `plugin.json`, which gives the plugin's name, version, description, and similar details. Everything else belongs at the top level of the plugin folder.

For a plugin named `expense-reports` with one skill and one MCP connector, the paths are:

```
expense-reports/.claude-plugin/plugin.json
expense-reports/skills/file-expense/SKILL.md
expense-reports/.mcp.json
expense-reports/README.md
```

Move your `skills` folder, `.mcp.json`, and `README.md` up one level so they sit beside `.claude-plugin/`, and leave `plugin.json` where it is.